**Q: I'm new to Claude Code. If Claude messes up a file, can I get the old version back? Do I have to switch something on first?**

You normally don't have to switch anything on. Claude Code snapshots the files Claude edits, and the `/rewind` command restores them from those snapshots. The setting behind this is `fileCheckpointingEnabled`, a Boolean whose default is `true`. It is valid in all four kinds of settings file: user (`~/.claude/settings.json`), project (`.claude/settings.json`), local (`.claude/settings.local.json`), and the managed settings your organization deploys. The default doesn't carry over to `-p` runs or Agent SDK sessions, where checkpointing is enabled separately.